Cosmos by Harness supports linked billing, a feature that is in beta. The condition for using it is that Anthropic bills the customer's Claude Platform organization directly. An organization that meets this condition can be linked in Cosmos by Harness. After the link is made, Anthropic bills the customer for the Claude usage that takes place in Cosmos by Harness.